`ccr_agent_slack_access_scope_deleted` is the Claude Compliance API activity (`GET /v1/compliance/activities`) recording that a Claude Code agent's access to an additional Slack channel was revoked. An additional channel is one beyond the channel that the agent is assigned to. The activity carries `agent_id` for the agent whose access was revoked (e.g. "cagt_01HX..."), `slack_team_id`, and `slack_channel_id` (e.g. "C01ABC..."), which is empty when the revoked grant covered the entire workspace.